Orange, a startup that translates digital manga into English, raised its delivery capacity with Claude. Anthropic's case study reports that the company increased capacity from 5 books per month to 50 books per month, which it describes as a 10x improvement. Orange is a small entertainment company in Asia Pacific and works with the Claude Platform.